The CLI authentication route for Claude Managed Agents (beta) on the Claude API has three parts. First comes a Claude Console account, created or accessed at https://platform.claude.com/. Second is installing `ant`, Anthropic's CLI. Third is signing in:

```bash
ant auth login
```

The command opens your browser. During the first sign-in you pick an organization, if you are a member of more than one, and afterwards a workspace.